`traces` is an optional body parameter of the Claude API's beta Update a Telemetry Destination endpoint, which edits an organization's OpenTelemetry export target. It carries the traces settings to change, and any setting it omits keeps its stored value. Sending the whole parameter as `null` sets every traces setting to its create default:

```json
{"traces": null}
```